Warehouse tablets on patchy Wi-Fi run a small Go program that asks the Claude API to tidy up damage reports. Some failures never reach the program's status-code switch and vanish without a log entry. The developer assumed that every error would carry an HTTP status.

In the Claude API Go SDK, `*anthropic.Error` represents a non-2xx response from the API. When `errors.As(err, &apierr)` returns false, the error is something else: a transport-level failure, such as a `*url.Error` wrapping a `*net.OpError`. It needs a branch of its own:

```go
_, err := client.Messages.New(ctx, params)
if err != nil {
    var apierr *anthropic.Error
    if errors.As(err, &apierr) {
        // API error: branch on apierr.StatusCode
    } else {
        // transport-level error (*url.Error wrapping *net.OpError, etc.)
    }
}
```

Network failures belong to the retryable category, so the `else` branch is where the tablet can queue the report for another attempt.